# Support Reply: "A File in My Read-Only Store Changed on Disk"

**The question.** A developer using Claude Managed Agents attaches two memory stores (public beta; text files that persist across sessions) to each session of a travel-planning agent. One is a destination guide shared by everyone and attached with `access: "read_only"`. The other belongs to one traveler and is attached `"read_write"`. After moving to a `self_hosted` environment, the developer found that a `bash` command had modified a guide file in the sandbox. Is the layout wrong, and should the system prompt list the access levels?

**The reply.** The layout is sound. Separate stores suit memory with different owners or lifecycles, and a read-only reference store paired with a writable per-user store is a standard case. A session can carry up to 8 stores, so there is also room for one per team or project while keeping a single agent config.

What changed with the move is how `"read_only"` is enforced:

| Sandbox | Enforced by |
| --- | --- |
| Cloud | The filesystem: the mount is read-only |
| Self-hosted | The worker's `write`/`edit` tools and the upload path |

Because the self-hosted filesystem isn't the enforcement point, `bash` can still alter the local copy there, which matches the observation.

Listing the access levels by hand would repeat what the agent already receives. For every attached store, the platform injects a brief description into the system prompt, covering the mount's name, path, `instructions` and access level.

One more condition applies to self-hosting: memory stores aren't available on self-hosted environments on Claude Platform on AWS or Claude Models on Google Cloud (Anthropic managed).